A Claude API span for a Messages request that has no parent, no `user.id`, and no `anthropic.request.service_tier` fits the OpenTelemetry span for a request inside a Message Batch. Of the request span attributes, `error.type` is the only one that such a span can have. Its source is the API, at the time that it processes the batched request, and it carries the same name as the span for an ordinary Messages call: `anthropic.messages.create`.